**Q: My understanding is that the hiring-screener skill wants every applicant answered, not just the ones I'm interviewing. True?**

True. The hiring-screener skill in Anthropic's small-business plugin treats silence toward candidates as a failure. It holds that a two-week no-reply costs more goodwill than any decline, because the candidate tells people, and in a trade in a mid-size town that reaches the person the owner wants to hire next year. With 40 applicants, the bad pattern is sending three invites and leaving the other 37 for later, "which means never." The skill tells Claude to draft all the replies in the same pass. Declines go out as soon as the decision is real, not when the role closes.